**Is the cookbook's pickle-based vector store meant for production?**

*Our team copied the `VectorDB` class from the Claude Cookbook's Contextual Retrieval guide. A colleague says that because Anthropic published it, it's the recommended production setup. True?*

Your colleague has that wrong. The September 2024 guide uses a simple in-memory vector database, saved to disk with Python's pickle serialization, for teaching reasons: the code is easy to understand and requires no external dependencies. For production use, the guide advises considering a hosted vector database solution.

The work you've built on the class isn't wasted, though. `VectorDB` follows the same interface patterns you would use with production solutions, so it is easy to swap out later for a hosted database once you move past prototyping your retrieval augmented generation (RAG) pipeline.